**Can a stored credential beat a block entry in Claude Tag?**

Only from an earlier level. In an Anthropic-hosted environment, Agent Proxy decides at the first level (channel, workspace, Slack defaults, wider) where a domain entry or Bundle credential matches. If a block entry matches there, the request is refused, whatever allow entry or credential matches beside it. If only an allow entry or credential matches there, the request goes through and later levels' blocks are never reached.

So when the workspace's Bundle blocks `api.example.com` and a Bundle attached to a channel allows it, that channel can reach the host. Read-only entries can also have a priority that the Claude Tag API (beta, Claude Enterprise only) doesn't show.